**How do I list the articles in a Zoom Virtual Agent knowledge base, and how do I add a new one?**

Both actions use the same path under the Knowledge Management tag of the Zoom Virtual Agent API, and the HTTP method decides which one runs. A GET request gets articles and has the operation ID `GetArticles`. A POST request creates an article and has the operation ID `CreateArticle`. The `{kbId}` placeholder stands for the knowledge base ID.

```
GET  /km/kbs/{kbId}/articles    GetArticles
POST /km/kbs/{kbId}/articles    CreateArticle
```

These paths are relative to the base URL `https://api.zoom.us/v2`, as listed in the Virtual Agent reference of the partner-built Zoom plugin for Claude in anthropics/knowledge-work-plugins.